**The 30-second repeat window in Linked billing**

The repeat window covers the 30 seconds after `auth.claude.com` replaces a customer's refresh token (Linked billing, Claude Platform OAuth beta). What a repeat of the replaced token gets inside it:

- First repeat: a new pair of tokens, with the pair you never received revoked.
- First repeat of a token that was under 30 seconds old when replaced: `invalid_grant`.
- Any later repeat: `invalid_grant`.

Neither `invalid_grant` outcome ends the connection between the customer's Claude organization and your user profile.